Whether Anthropic has confirmed who built a plugin can be read from the developer tier on its Claude marketplace listing. A tier of "Verified" means that the plugin comes from a developer whose identity Anthropic has verified. One listing with this tier is the Tableau plugin, where "Verified" appears next to the credit "Made by Tableau."